Skills and plugins are counted as one total when a role-based access control (RBAC) group's skill shares in one organization are revoked in bulk. The Claude Compliance API reports that total in `revoked_count`, so two IDs in `skill_ids` and one in `plugin_ids` give a count of 3. Comparing the number with `skill_ids` alone would leave out the plugins. The entry comes from `GET /v1/compliance/activities`, identifies the group in `group_id`, and has the type `group_skill_shares_revoked`.